**A colleague told me to make one Claude API call per document format, since a response can only use a single citation style. True?**

It isn't. The citation type follows the document being cited, so one response can contain all three:

| Cited document | Citation `type` | Location given as |
| --- | --- | --- |
| Plain text | `char_location` | Character indices, 0-indexed |
| PDF | `page_location` | Page numbers, 1-indexed |
| Custom content (text blocks you chunk yourself) | `content_block_location` | Block indices, 0-indexed |

An answer drawing on a text memo, a PDF report and a hand-split checklist may cite the memo by characters, the report by pages and the checklist by blocks. Check each citation's `type` before reading its location fields.